**I use Claude Tag a fair amount and keep going back and forth on whether to tag it in a Slack channel or just DM it. Is there a rule of thumb?**

Put shared work in channels. There Claude acts under its own service accounts with the access an admin applied, and everyone in the channel gets the same capability. Choose a one-to-one DM for personal tasks, or for data you would prefer to access under your own authenticated identity instead of a shared channel credential. With a connected Claude account, the DM session uses your claude.ai account and personal connectors. A deploy test the whole team is waiting on suits a channel, while a task on files in your own Drive suits a DM.